**Q: Every positive test prompt I wrote triggers my Agent Skill. Does that prove the description is good?**

It depends on how easy those prompts are. If a query already asks for exactly what the skill does, any reasonable description would trigger, so a pass says little about yours.

The most useful should-trigger eval queries, meaning prompts labeled as ones that ought to activate the skill, are those where the skill would help but the connection isn't obvious from the query alone. In those cases the wording of the `description` makes the difference. For a CSV analysis skill, "analyze this CSV" names the domain outright, while "my boss wants a chart from this data file" describes the need without naming it. Add more prompts of the second kind.